For Claude to work with an outside service from Slack, such as your billing API, the credential for that service needs a place to live. That place is a Claude Tag Bundle. When an organization wants its own systems to put those credentials in place and swap in new secrets over time, the interface to use is the Claude Tag API, a beta available only to Claude Enterprise organizations.